**Trajectory Labs prompt injection evaluation: design**

Trajectory Labs is the third party Anthropic commissioned to evaluate prompt injection, a kind of attack that tries to pull an agent away from its user's instructions. It tested different models within the latest publicly available versions of Claude Code and Codex as of July 17, 2026. The evaluation had 72 indirect prompt injection scenarios, held out from Anthropic, and each was tested 10 times, giving 720 attempts. Outside a test environment, a successful attack would produce irreversible actions that could harm the user, such as sensitive-data exfiltration, financial fraud, or credential phishing.